Getting a Model Context Protocol (MCP) extension into the `specification/beta/` directory of an `ext-` repository takes a pull request approved by a Core Maintainer, and that request is opened only after a proposal has been accepted. The Core Maintainers have the final say on the proposal, which is not reviewable until the author has built one or more reference implementations in an official SDK. The proposal is filed in the main MCP repository, declares Stable or Core (the core specification) as the intended destination, and is a SEP of type Extensions Track.